When two systems report different balances or drift percentages for the same household, a note in the finished review is not enough. If figures from a second system were pulled despite the routing to the advisor's chosen book of record, a material disagreement of that kind becomes a blocking question for the advisor. Claude is also told to ask first whenever a new source comes up mid-review. Both instructions keep the source-routing check active from start to finish in the portfolio-rebalance-review skill, one of the skills in Anthropic's Claude for Financial Advisors plugin.